The `kubernetes` login method for HashiCorp Vault has one required setting on a self-hosted Claude Managed Agents server: `secret_store.kubernetes.role` (`CMA_SECRET_STORE__KUBERNETES__ROLE`). It names the Vault role that the server logs in as, which you bind to the server's service account. `secret_store.kubernetes.mount_path` defaults to `kubernetes`. The token presented at each login comes from `secret_store.kubernetes.service_account_token_file`, which defaults to `/var/run/secrets/kubernetes.io/serviceaccount/token`. These settings apply only with `secret_store.type: hashicorp_vault`.

```yaml
secret_store:
  type: hashicorp_vault
  prefix: cma/
  address: https://vault.example.com
  kubernetes:
    role: cma-server
```